The compiler complains about an assignment mismatch on the first line that a developer writes for a parking-garage kiosk backend in Go. The backend is meant to answer drivers' questions with Claude Models on Google Cloud (Anthropic managed), and the developer assigned the constructor's result to a single variable.

The Go constructor returns two values, a `*googlecloud.Client` and an error, and it takes a context and a `googlecloud.ClientConfig`. Install the module first:

```bash
go get github.com/anthropics/anthropic-sdk-go/v2
```

```go
import "github.com/anthropics/anthropic-sdk-go/v2/googlecloud"

client, err := googlecloud.NewClient(ctx, googlecloud.ClientConfig{})
if err != nil {
	return err
}
```

This client is in beta and targets the Anthropic-operated API, not Vertex AI. Every Anthropic SDK import in the project must use the same module path, because mixing `/v2` imports with the bare path does not compile.